A team that wants its engineers involved only at chosen points in the work can set checkpoints and leave the rest to agents. In this design an event starts things off: someone assigns a ticket, for example, or a pull request opens, and an agent wakes and carries out the work. Engineers are called in at the checkpoints that the team has set and nowhere else. That is how the Claude Marketplace listing describes the agents in Cosmos by Harness.